**Briefing: Capitec's use of Claude in figures**

*Subject:* Capitec, a bank in South Africa and one of the country's largest by client volume. All figures come from the Claude customer case study on the bank.

**Over 26 million clients.** Just over half of them handle nearly all of their banking through the Capitec app instead of visiting a branch.

**Around 150 engineers.** This group keeps the app running and rebuilt it on Amazon Web Services (AWS). It sits within a technology team of about 1,000.

**600 databases.** Claude runs against 600 production Amazon Aurora PostgreSQL databases through read replicas and a proxy that checks the cost of each query. Group CIO Andrew Baker said of the set-up, "It can't drop tables, it can't delete, it can do nothing, and it cannot shock our ecosystem." He added that the bank had never had an incident caused by AI to date.

**One engineer, four months.** A single engineer using Claude Code, a coding agent, took a rebuild of internet banking to staff pilot in four months, despite never having seen the codebase. In that time he picked a framework, planned how to dismantle the system, and chose to retire the old internet banking APIs in favor of the app's more modern backend.

**At least half of commits returned.** Every code commit at Capitec is screened by Claude before it reaches a senior engineer, and at least half are sent back because they miss the quality bar.